When should the typing indicator switch on, and when should it go away? A developer adding Claude to a hotel lobby's check-in screen reads the stream over plain HTTP and needs to know the order in which things arrive.

Raw HTTP streams from the Claude API come as Server-Sent Events (SSE). For a reply made of one text block, the event types run in this sequence:

```
message_start
content_block_start
content_block_delta
content_block_stop
message_delta
message_stop
```

`message_start` opens the message once and carries its metadata. The three `content_block_*` events begin the block, deliver its text and finish it, with `content_block_delta` repeating for each token or chunk. After the block closes, `message_delta` brings `stop_reason` and usage. `message_stop` fires once at the end. The screen can show its indicator at `message_start` and remove it at `message_stop`, since the block's end is not yet the message's end.